# Reply to a colleague: how far does one key reach?

Hi Dana,

You asked whether attaching a customer-managed encryption key (CMEK) in one of our organizations gives the whole group Access Transparency, meaning the record of Anthropic personnel viewing covered content. It doesn't. Each organization follows the first case that fits it, and none of the cases spreads to other organizations under our parent organization.

**The organization that serves our customers.** We offer Enterprise Frontier Safeguards to customers, and this organization carries their traffic. That situation heads the list, so it decides the outcome ahead of any rule about platforms. Attaching a key won't turn on Access Transparency for that entire organization. There it comes on one workspace at a time.

**The Claude Enterprise organization.** Neither earlier case applies to it: it doesn't offer Enterprise Frontier Safeguards, and it isn't on Claude Platform, Claude Platform on AWS or Claude Models on Google Cloud (Anthropic managed). Attaching a key therefore turns Access Transparency on for that whole organization. The limit to keep in mind is that content in claude.ai is still not covered.

**The subsidiary with the older key.** You assumed this one was done because its key is in place. An organization can have a key attached and Access Transparency off. To find out, contact our Anthropic account representative.

Regards,
Ilya